A property management company receives leases as PDF files and wants Claude to pull out rent amounts and renewal dates. Its tenant portal talks to Claude on Amazon Bedrock with the Converse API, while a nightly job uses the InvokeModel API. The developer assumes that only one of the two can read these documents and is preparing to rewrite half of the code.

No rewrite is needed for this. PDF support for Claude on Bedrock's `bedrock-runtime` endpoint is available through both APIs: Converse and InvokeModel. The portal and the nightly job can each keep the API they already use and still send leases to Claude.

Two related limits apply on this endpoint. URL sources for documents and the Files API are not supported, and Bedrock caps a request payload at 20 MB.